**Does a wrong plugin path stop the session?**

*I assumed a typo in a plugin path would make my Claude Agent SDK session fail at startup, so I never added a check. Is that right?*

That assumption is mistaken. Given a path that doesn't exist, the Claude Agent SDK skips that plugin and the session goes ahead without it. The sign is in the init message, the system message with subtype `init`: the skipped plugin is absent from its `plugins` list. Read that list to confirm every plugin you passed has loaded. In Python:

```python
from claude_agent_sdk import query, ClaudeAgentOptions, SystemMessage

async def main():
    options = ClaudeAgentOptions(
        plugins=[{"type": "local", "path": "./my-plugin"}]
    )
    async for message in query(prompt="Hello", options=options):
        if isinstance(message, SystemMessage) and message.subtype == "init":
            print(message.data.get("plugins"))
```

TypeScript exposes the same list as `message.plugins`.